**Checking output throughput against the limit**

*Our app generates long responses. Which Claude Console chart tells me whether output volume is nearing its cap?*

Look at "Rate Limit Use - Output Tokens" on the Usage page (platform.claude.com/usage). It displays the hourly maximum number of output tokens per minute, abbreviated OTPM, alongside your current OTPM rate limit. Each hour's value is therefore a peak and not an average, and the gap between that peak and the limit is your remaining room. The chart belongs to the rate limit use section, which shows one model at a time, so choose the model your app calls from the dropdown in that section's upper left corner.